**Q: I was told Claude Desktop never forwards my SSH agent to the remote machine. So why could I use my local keys from the session's terminal?**

Check your app version. The connection that carries an SSH remote session always keeps agent forwarding off, but the terminal doesn't always use that connection. It starts its own `ssh` when it can't use the session's connection, and every time the built-in SSH client makes the connection. Before Claude Desktop 4.16336.0, that `ssh` applies the forwarding, Kerberos delegation and `LocalCommand` settings from the host's `~/.ssh/config` entry, so `ForwardAgent yes` sends your agent to the host. In 4.16336.0 or later, the terminal's `ssh` leaves forwarding, Kerberos delegation and command settings off as well.